Because a generic application relies on the data of its Reference Listed Drug, it calls for neither efficacy nor safety trials. The required clinical data is limited to bioequivalence work, which consists of a single-dose pharmacokinetic study plus a steady-state pharmacokinetic study where one is applicable. That is how the data requirement for an abbreviated new drug application (ANDA) is described by the clinical-trial-protocol skill, the Claude Code skill for drafting preliminary trial protocols that Anthropic keeps in its anthropics/healthcare GitHub repository.